Mitratech Legal is a plugin listed in the Claude marketplace. It connects Claude to the Mitratech Legal Platform with ARIES™. Once it is connected, a user can work from within Claude on the matters, invoices, approvals and records held in Mitratech TeamConnect. The marketplace listing names three broad uses for the plugin: finding information, summarizing matters, and taking action across legal work in TeamConnect.